At an architecture firm, a developer is building a monthly report that bills Claude usage back to client jobs. She asks for spend grouped by "jobcode" and gets a `400` error.

She is using the Usage and Cost Analytics API's reporting by project tag (beta, header `analytics-usage-cost-2026-08-24`). A project tag labels a project with a key and a value. Two setup problems can produce this error. First, the organization may not have access to project tags; the support article "Track spend by cost code with project tags" explains who has access. Second, the request may group by a tag key that the organization hasn't created.

For the second cause, she opens the tags page in claude.ai at https://claude.ai/admin-settings/tags and compares the key in her request with the tag's name there. If the names differ, she corrects the key and sends the request again.